A 3D-print shop's assistant starts a slicing job on a separate machine. After the application reports the job as finished, the machine often emits a trailing cleanup line, and the developer's forwarding code would pass that along too.

The slicing call uses async tools on the Claude Messages API. The application first answers with a `tool_result` whose `status` is `"running"`, can send more running results as progress, and ends the call with a final result, such as one with `status: "completed"` or no `status`. Nothing should be sent for a call after its final result.

The application already tracks which calls are running, since the API doesn't report that. Mark the slicing call as ended once its final result goes out, and drop any output that arrives for it later, including the cleanup line.